Working through several related topics in one long conversation depends on the model retaining earlier instructions and what it learned about the person's understanding. A learner holding a concept map of connected ideas can request a sequence that takes each idea singly and pairs it with a workbook exercise, and the findings from the original diagnosis stay in effect from topic to topic. This is possible because Claude Opus 5.5 does not drift from instructions as a conversation grows longer.